**Q: Highlighted some text in Claude Code fullscreen. How do I copy it, and is there a key to drop the highlight?**

Copy it with Ctrl+Shift+C or Cmd+C. Both run `selection:copy`, which puts the selected text on the clipboard. The `cmd` modifier is detected only in terminals that report the Super modifier, and most terminals don't send it.

For dropping the highlight, Claude Code offers `selection:clear`, which clears the active text selection. It requires v2.1.234 or later and is unbound by default. Both actions are in the `Scroll` context, available when fullscreen rendering is enabled. This example adds a key in `~/.claude/keybindings.json`:

```json
{
  "bindings": [
    {
      "context": "Scroll",
      "bindings": {
        "meta+x": "selection:clear"
      }
    }
  ]
}
```